A trivia-night hosting app wants conversation records delivered to the Amazon S3 bucket it already connected. The developer has been pressing save once an hour, hoping the refusal is temporary.

Her bucket is customer-owned storage for Enterprise Frontier Safeguards (EFS, beta), and its IAM roles have fixed names such as `anthropic-efs-ingest`. Such a bucket can't receive Transcripts and Safety Cases, so retrying under **Safety Case and Transcript storage** doesn't help. She must not use the setup file to update that bucket's setup.

The fix is to change to a new bucket and select it under both **Sealed Safety Data storage** and **Safety Case and Transcript storage** before saving. On Claude Platform on AWS, she asks her Anthropic account team before doing anything else. If the Claude Console dialog gives her a file with fixed role names, she doesn't run it and contacts the account team.